**Our staff chat on claude.ai and our engineers work in Claude Console. How do those two fit together in Claude Enterprise?**

*I'm new to administering this and trying to picture the structure before using the Compliance API.*

In a Claude Enterprise tenant, both hang off a single parent organization, the top-level container that centralizes identity. The organizations linked to it come in two kinds:

- **claude.ai organizations**, where users chat and store content.
- **Claude Console organizations**, where users manage Claude API workloads.

A tenant has exactly one parent. Check whether your engineers' Claude Console organization is linked to it, because a Console organization with no parent is standalone and is not part of a Claude Enterprise tenant.